**The `usage` field**

`usage` (`Usage` in the C# and Go SDKs) is the row field that reports token usage when a request by project and project tag goes to the usage endpoint of the Usage and Cost Analytics API. It sits where a cost report has `cost`. The endpoint accepts the same parameters as the cost request and shares its range of up to 31 days. Grouping by project or tag is in beta for Claude Enterprise organizations with access to project tags.